The accessibility tree, elements, forms and tabs are the four things an agent can read when it uses Anthropic's browser use tool. The accessibility tree is a structured description of what a page contains. This reading takes place inside the viewport, or visible page area, of a browser that the developer's application hosts. The client toolset that does it is named `browser_toolset_20260801`.